One guard against missing data is not always enough when Python code inspects Claude model features. After confirming that a model from the Claude Models API has capability data at all, the code may still meet an empty entry further down. The outer value to test is `m.capabilities`, and an example of an inner one is `context_management.compact_20260112`. In the Anthropic Python SDK either of them can be `None`.

```python
for m in client.models.list():   # client: Python SDK client
    if m.capabilities is None:
        continue
    if m.capabilities.context_management.compact_20260112 is None:
        continue
    print(m.id)
```